**Q: If a Bedrock Managed Agents session returns an error code my client has never seen, do I have to treat it as unparseable until I update my code?**

No. A `session.error` event in the beta Managed Agents API on Amazon Bedrock reports a problem during session execution, and its `error` field has a fallback variant, `BetaManagedAgentsUnknownErrorObject`. That variant stands for an unknown or unexpected error that occurred while the session was executing.

A client that doesn't recognize a new error code can match on just two fields, `retry_status` and `message`. In practice, your handler can branch on the variants it knows, such as model overloaded or MCP connection failed, and use a default branch that reads only those two fields for anything else.